If **Organization settings** for your Claude Team or Enterprise organization shows a **Plugins** page, another marketplace is added from the **Marketplaces** page with **Add marketplace**. The **Plugins** page handles these sources: an Anthropic catalog through **Browse Anthropic sources**, a skill file or plugin zip through **Upload a file**, a plugin marketplace repository through **Sync from GitHub** or **Sync from GitLab**, and a plugin written in the browser through **Create a plugin**. You reach those choices by selecting **Add plugins**.